**The `github-actions` example issuer**

`github-actions` is the `name` of the federation issuer shown in the example 200 response of List Federation Issuers, the Claude API's beta endpoint `GET /v1/organizations/federation_issuers`. Its `issuer_url` is `https://token.actions.githubusercontent.com`. The two fields look like this inside the issuer object in the `data` array:

```json
{
  "issuer_url": "https://token.actions.githubusercontent.com",
  "name": "github-actions"
}
```

It is the only issuer in that example's `data` array.